After a delegated bug fix, Amara can't see the changes in her main checkout. The helper agent worked in its own separate copy of the project, and she has been hunting through directories to find it.

The TypeScript Agent SDK tells her where it is. If Claude Code kept the subagent's isolated worktree (that separate working copy), the `"completed"` variant of `AgentOutput`, the `Agent` tool's result, gives its location in `worktreePath`. `worktreeBranch` gives the worktree's branch and is present when Claude Code created the worktree with git.

```typescript
import type { AgentOutput } from "@anthropic-ai/claude-agent-sdk/sdk-tools";

function showWorktree(out: AgentOutput) {
  if (out.status !== "completed" || !out.worktreePath) return;
  console.log(out.worktreePath, out.worktreeBranch ?? "(no branch)");
}
```

Both fields are optional, so Amara checks them separately. The published type omitted both before v2.1.207, and results recorded by earlier versions can lack them.